**Walkthrough: preparing customer slides by voice with Claude**

Daniel has a Team plan and a customer meeting tomorrow. He uses voice mode, Claude's spoken conversation feature, to hand Claude a task, which means asking it to make or update something like a document, presentation or spreadsheet while the conversation continues.

His plan qualifies, since tasks in voice mode are available on Pro, Max, Ultra and Team. A colleague on Free or Enterprise would not have them. Daniel could do this on Claude Mobile, Claude Desktop, the web or CarPlay, but not in Claude for Apple Watch.

First he starts voice mode in a chat and says, "I'm meeting a customer tomorrow. Find my notes from our last few calls and make me some slides."

Daniel has connected Google Docs and Google Calendar. In voice mode Claude can use connected tools like these, as well as Gmail, Slack and web search. The tools work as they do in text chat and follow the plan's rules, under which Free permits one connected tool and paid plans permit more. While Claude works on the slides, Daniel keeps talking and asks it to check his calendar. Using several tools at once can add a short delay, and not every result can be displayed on screen.

Midway, he wants Claude to have an exact URL, so he switches to text and types it. The earlier context carries over, and he then returns to voice in the same conversation.

Claude tells him about the results as they talk, and he opens the finished slides in that chat. Tasks count toward usage limits, so Daniel may reach his limit sooner than in a regular voice conversation.